The "OAuth" and "Headers" settings of a managed MCP server in the Enterprise Admin Console determine how the Claude for Microsoft 365 add-in connects to it. With "None" and at least one "Headers" entry, the add-in sends those headers and skips sign-in, so a server that requires no sign-in still needs an entry such as `X-Tenant-ID`. With "Auto-register (dynamic client registration)", or "None" with empty "Headers", each member selects "Connect" in the "Connectors" menu and signs in with OAuth. The authorization server must then support dynamic client registration.